# Questions and Answers: Permission Policies and URL Sources in `anthropic_beta_bedrock_agent`

**What is `anthropic_beta_bedrock_agent`?**
It is a data source of the Anthropic Terraform provider, which is in public beta. It represents a Managed Agents agent on Amazon Bedrock and reports per-tool settings under `tools.agent_toolset_20260401.configs`.

**What does a `permission_policy` contain?**
A `permission_policy` is the permission policy for tool execution. For the `edit`, `glob`, `grep` and `read` configs it has three nested attributes, all read-only. Taking `edit` as the example, the paths are:

```text
tools.agent_toolset_20260401.configs.edit.permission_policy.always_allow
tools.agent_toolset_20260401.configs.edit.permission_policy.always_ask
tools.agent_toolset_20260401.configs.edit.permission_policy.auto
```

Replacing `edit` with `glob`, `grep` or `read` gives the matching paths for those tools.

**Are there fields inside `always_allow`, `always_ask` or `auto`?**
The generated schema shows none. Each of the three has a nested schema entry, and every such entry is empty.

**Besides the policy, what do `glob`, `grep` and `read` report?**
Just one thing, the Boolean `enabled`. Together with `permission_policy`, that makes exactly two read-only attributes for each of these three tools.

**Which attribute tells me where `web_fetch` may get its URLs?**
That is `url_sources`, a read-only attribute of `tools.agent_toolset_20260401.configs.web_fetch`. It describes which sources contribute URLs that the `web_fetch` tool may fetch, and it is always given in the object form.

**What does a null `url_sources` mean?**
Null means that the attribute was not set, and in that case every source is allowed to contribute URLs.